**Why a network blip can stop automatic tool execution**

A research assistant for a newsroom stops running its archive-search function partway through long jobs. The developer traces each case to a moment when the goroutine reading agent events lost its stream and returned.

The app uses the session tool runner for Claude Managed Agents in the Go SDK (beta), which executes allowed custom tool calls. In the standard pattern, the developer's own event loop runs beside it, and both share a context that is cancelled when the loop returns:

```go
runCtx, stop := context.WithCancel(ctx)
go func() {
    defer stop()
    followSession(runCtx)
}()
```

`followSession` is the developer's loop, and `runCtx` is also given to `NewToolRunner`. When the loop returns, the runner stops, even though the runner handles its own reconnects. The loop has two duties here: it sends the `user.message` event, and it must reconnect until the turn is over.